Kwame supports a data engineering team on Claude Desktop on third-party (3P). He wants plugins in local Code sessions to stop updating, but he wants to keep the app's own updates, product analytics and users' marketplaces. Each Claude Desktop key that stops plugin updates removes one of those.

The narrower tool is `DISABLE_AUTOUPDATER`, set to `1` in the `env` block of Claude Code's managed settings:

```json
{ "env": { "DISABLE_AUTOUPDATER": "1" } }
```

Several cautions apply. Where a user also runs Claude Code in a terminal on the device, the setting stops Claude Code's own updates and plugin updates there too. A user's `FORCE_AUTOUPDATE_PLUGINS` overrides it. New managed settings can replace Claude Desktop's policy, including the sandbox, so Kwame follows the procedure "Add a key to Claude Code managed settings". Organizations on the Enterprise Admin Console whose developers sign in from Claude Code need a different route.